Before heading out to walk his dog, a bookkeeper named Hamid sets an agent to work through a month of invoices. He would like to hear about it if the job stalls, but he is unsure what to say to arrange that, or whether his phone might ring without his having asked.

The callmemcp component of CallMeMCP Phone, a plugin in the Claude marketplace, is described as calling or texting the user's own phone through CallMeMCP when the user asks for it. Its description gives three sample requests: "call me", "text me when it's done" and "ring me if you get stuck". The third fits Hamid's case, while the second suits someone who only wants word of completion. The component uses the callmemcp MCP tools, and the plugin needs the /call-me app from callmemcp.com.